**Totals that leave out standalone chats**

A business analyst at a marketing agency pulls Claude spend per code through the API. Account managers also put codes on one-off chats and Claude Code sessions, and none of that spend appears in her results.

Her grouping is the cause. In the Analytics API cost report for Claude Enterprise (beta, `read:analytics` scope), two forms exist for a tag such as `cost_code`:

```
group_by[]=tags.claude_project[cost_code]
group_by[]=tags.claude_apps[cost_code]
```

The first counts projects only. The second counts the tag across projects, chats and sessions, which is what she needs in her call to `GET /v1/organizations/analytics/cost`.

One caution applies when she filters by tag: the filter text travels in the URL, so it may appear in request logs.